**We sell software that customers deploy on whichever cloud they already use. Can I promise them Claude image input everywhere if I stick to the Messages API?**

You can promise it on all seven platforms, for all models: the Claude API, Claude Platform on AWS, Claude Models on Google Cloud (Anthropic managed), Amazon Bedrock, Amazon Bedrock (bedrock-runtime), Claude Models on Google Cloud (Google managed), and Microsoft Foundry.

Don't promise identical limits, though. The two Bedrock variants and the Google managed offering accept base64-encoded images only and have lower request size limits. The Bedrock variants additionally cap each image at 5 MB in base64-encoded form. Embedding images as base64 is the way to share one code path with those three platforms, since URL and Files API `file_id` sources aren't accepted there.